A design teacher in Sydney browses the gallery of Claude-made tools that is open to everyone and asks who decided what appears at the front. She wants to know before pointing her students to it.

Anthropic made those choices. It said in December 2026 that it wanted the public Explore page to feel like a small exhibition, so it chose each featured artifact itself. An artifact is something made by describing it to Claude, such as a dashboard or a pricing calculator. The page started with work from people at Anthropic and a few creators whom Anthropic invited.

Being chosen doesn't mean being fully checked. Anthropic says it hasn't verified everything these artifacts do, so the teacher should tell her students to check what an artifact can access before they connect their accounts. The public page isn't available in the EU or UK.